# How to delete an environment with curl on the Claude API

This procedure removes one environment through the Claude API's beta Delete Environment endpoint, `DELETE /v1/environments/{environment_id}`, calling `api.anthropic.com` directly with an API key.

**Step 1. Set two shell variables.** Put your API key in `ANTHROPIC_API_KEY` and the ID of the environment you want to remove in `ENVIRONMENT_ID`.

**Step 2. Send the request.** Use the DELETE method, and pass the API key as a bearer token in the `Authorization` header:

```bash
curl https://api.anthropic.com/v1/environments/$ENVIRONMENT_ID \
    -X DELETE \
    -H 'anthropic-version: 2026-10-21' \
    -H 'anthropic-beta: managed-agents-2026-04-01' \
    -H "Authorization: Bearer $ANTHROPIC_API_KEY"
```

Two fixed headers go along with the credential. `anthropic-beta: managed-agents-2026-04-01` is the Managed Agents beta header, and `anthropic-version: 2026-10-21` names the API version. The `Authorization` header is written in double quotes so that the shell expands the variable, while the two constant headers can stay in single quotes.

**Step 3. Read the confirmation.** A successful call returns HTTP 200 with a short JSON body:

```json
{
  "id": "env_011CZkZ9X2dpNyB7HsEFoRfW",
  "environment_id": "env_011CZkZ9X2dpNyB7HsEFoRfW",
  "type": "environment_deleted"
}
```

Check that `type` reads `environment_deleted` and that `environment_id` matches the ID you sent. The identifier appears twice because `id` is a deprecated duplicate of `environment_id`, so the field to compare is `environment_id`.

This URL and credential apply to the Claude API itself. Claude Platform on AWS and Google Cloud (Anthropic managed) offer the same operation at their own URLs and with their own authentication.